Anthropic's small-business plugin includes the social-content-engine skill, which describes a mix-up between two Canva identifiers. The `job_id` identifies an upload job, and the `asset.id` identifies the uploaded image. According to the skill, if Claude does not wait for the upload job to complete and puts the `job_id` into the autofill data, the design shows a placeholder landscape instead of the product photo. For that reason the skill instructs Claude to verify that every image field holds a confirmed `asset.id` before calling `POST /autofills`.